**Q: Key features of the Figma plugin for Claude Code? Short list, please.**

The plugin's listing in the Claude plugin marketplace names four key features. First, it extracts structured design data from Figma frames, specifically layout, typography and colors. Second, it fetches design variables and tokens. Third, it maps Figma components to your existing codebase via Code Connect, which links a component in a design to its implementation in code. Fourth, it captures visual references for validation. Some of these features correspond to example prompts in the listing. "Extract the color variables from this design file" draws on variable fetching, and "Connect my Button component to its Figma counterpart" draws on component mapping.